Three kinds of content go unchecked when an organization stops extracted file text from reaching its AI security server through Inference hooks (Claude Enterprise): members' prompts, tool calls, and text that an app puts in a message. The server that returns allow or deny verdicts no longer receives any of them. The reason is that one switch governs them along with the prompt frames that can carry text from allowed files. That switch is **Check prompts and tool calls**; its default is on, and HIPAA-ready Enterprise plans and a few other organization types can't turn it off.